The changelog of the email-agent demo, part of the anthropics/claude-agent-sdk-demos repository, is where all notable changes to that project are documented. Two conventions shape it. The format of its entries is based on Keep a Changelog 1.0.0, published at https://keepachangelog.com/en/1.0.0/. For versioning, the project adheres to Semantic Versioning 2.0.0, specified at https://semver.org/spec/v2.0.0.html. Its entries include an Unreleased heading and a 1.0.0 heading dated 2025-08-01.